Rahul is writing a shipping-fee calculator for an online furniture shop. He wants proof that it works, but his habit is to add a few checks after the code is done, shaped around whatever the code already does.

The test-driven development workflow in Claude Code reverses that order, so the tests come before the feature code. It has four steps:

1. Rahul shares the files relevant to the feature with Claude.
2. He asks Claude to think of test cases and tells it specifically not to write any code yet.
3. He selects only the tests that look relevant to the fee calculator and asks Claude to implement those.
4. He asks Claude to write code that passes the tests, and Claude iterates on a solution until they pass.

This workflow requires more upfront effort, including Rahul's own review of the proposed cases.